**Claude Desktop: where did the attribution and artifact preview keys go in JSON?**

*Our notes for Claude Desktop v1.24012.0 have `userContentRendererUrl` nested under an `appearance` object. A colleague says that's wrong. Who is right?*

Your colleague is. Claude Desktop v1.24012.0 (2026-07-21) added two MDM (device management) keys: `enduserAttribution`, a boolean for end-user attribution, and `userContentRendererUrl`, a string holding the origin of the artifact preview iframe. That release's JSON configuration placed both at the top level, next to the strings `deploymentDisplayName` and `deploymentDisplaySubtitle`:

```json
{
  "deploymentDisplayName": "<string>",
  "deploymentDisplaySubtitle": "<string>",
  "enduserAttribution": "<boolean>",
  "userContentRendererUrl": "<string>"
}
```

Watch the spelling on later versions. Release v1.25927.0 (2026-08-04) renamed `enduserAttribution` to `endUserAttribution`; the old spelling was still accepted but recorded a configuration warning.